A member of a Claude Enterprise organization can ask Claude a question, read the reply, and then have Claude work through files and hand back a finished result, all in one conversation. There is no decision up front about whether to open chat or Claude Cowork, which members previously had to make. The two have been joined on web, desktop, and mobile, and the combined experience is called unified Claude.